# Scenario: checking adoption across Claude products

Dana, an Owner on a Claude Enterprise plan, has to report how widely her organization uses each Claude product.

She begins on the Analytics Overview page. The Summary gives her weekly active members, pull requests created in Code and sessions in Cowork. Under "Who's using Claude?" she finds active members and assigned seats, groups and members, and she uses the dropdown on the Active members and assigned seats chart to filter by product, Claude Design included.

At Analytics > Claude Chat she notes chats per day, the total number of chats, the top members by chats and the percentage of users with 1 or more chat. The page gives matching daily counts and percentages for projects and artifacts, lists each project's users, conversations and messages, and names the top members by project usage and the top 10 users by artifacts generated. She adds a caveat: project figures cover classic projects only. Activity in the new version counts toward the product it bills to, and the dashboard doesn't break it down per project.

Analytics > Cowork supplies Claude Cowork sessions per day, the percentage of users with at least one session, and daily, weekly and monthly active Cowork users.

Because Claude Design is enabled for her organization, as its analytics require, Analytics > Claude Design shows daily, weekly and monthly active users. She sets the trend chart to 3 months (1 week, 1 month and 1 year are the other choices) and records that the data is in UTC and refreshes daily.